Two colleagues at a retail chain compare screens during a call. Lena says "just click Billing," and Omar insists there is no such item in his organization settings. He is about to report a bug.

Nothing is broken. On Claude Enterprise plans, members whose role is set to "Custom" see only the organization settings sections that their admin permissions cover. Admin permissions are the grants in a custom role that open administrative areas such as billing or privacy. When a member has no access to an area, its section doesn't appear at all.

If Omar needs Billing, an Owner can set that area to "Can view" or "Can manage" on the Permissions tab of a role assigned to his group. With "Can view," he sees the pages with controls disabled or shown as read-only.